Can a platform hand the document it uses for Enterprise Frontier Safeguards (EFS) matching to a colleague with no part in checking eligibility, or to anyone outside the organization? It can't. Sharing is limited to those inside the organization whose eligibility work requires seeing it, and checking eligibility is the one permitted use. These restrictions apply because Anthropic's eligibility list is confidential under the platform's Agreement with Anthropic.